**`Cross-session message was dropped at the recipient session's inbox`**

Claude Code shows this line when Claude sent a cross-session message, meaning a message to another of your sessions on the same machine, and that session's inbox discarded it before Claude there read it. The recipient is named in the line, and any reason the recipient supplied follows a dash:

```text
Cross-session message was dropped at the recipient session's inbox (recipient: uds:/tmp/cc-socks/13605.sock) and not delivered — its queue of undelivered peer messages was full. Claude was told not to resend right away.
```

When several messages were lost, a single line can report them together, opening with a plural such as `Cross-session messages (12) were dropped`.